Claude Sonnet 3.5 and Claude Haiku 3.5 each had a Claude API release in late 2024. The upgraded Claude Sonnet 3.5 became available on October 22, 2024. Claude Haiku 3.5 followed on November 4, 2024, as a text-only model. Vision support, which lets a model analyze images, was added to Claude Haiku 3.5 later, on February 24, 2025.